**Fast mode costs and conditions after leaving Claude Opus 5**

At $16 USD per million input tokens and $80 USD per million output tokens, fast mode on Claude Fable 5.2 costs more than the $10 USD and $50 USD of Claude Opus 5 in fast mode, so measure cost again. In Messages API requests on the Claude API, retain the setting only when the target model has fast mode. Claude Managed Agents configurations should drop it. The `fast-mode-2026-02-01` header is optional on Claude Fable 5.2 and can stay in place. The setting in question is `speed: "fast"`.